A contractor is writing typed client code for a game studio that wants to read the messages Anthropic has flagged for it. He needs the name of the type that carries the saved record of a call, and he needs to know whether it comes in several forms.

In the review API of Anthropic's beta Compliance API, that type is `BetaComplianceReviewMessageContent`, defined as the stored copy of one call. Only one variant is listed:

```
BetaComplianceReviewMessageContent = BetaComplianceReviewCreateMessageContent
```

He models the content with the one variant, `BetaComplianceReviewCreateMessageContent`, and treats each value as the copy of a single call. For the case where a message's content isn't returned, a different type, `BetaComplianceReviewContentUnavailableReason`, gives the reason.